Mother's Day orders are pouring into a florist marketplace when a deploy of Claude's link to the delivery-slot server halts with `chart reference digest mismatch`. The error prints the registry's digest, and copying it into the command looks like the quick way out.

Don't copy it. For a Claude Enterprise MCP tunnel on Helm, the registry's digest in that error can belong to a replaced chart. Check the chart version and the digest in your command against your own records or the MCP tunnel releases page. If both turn out to be correct, contact your Anthropic account team.

An urgent change need not wait for the answer. Remove `:<chart-version>` from the chart address and keep the digest that you verified.